**When Claude overwrites a file, where does Replay Theater get the "before" text? And why did one of my files show as entirely deleted and re-added?**

For a call to Claude Code's Write tool, which can replace a whole file, the Replay Theater mod reads the existing text from disk just before the write happens. That copy becomes the old side of the diff.

The all-deleted, all-added view comes from file size. Once a file is over 400 lines, Replay Theater does no line matching: it presents the old content as all removed, followed by the new content as all added. The usual display cap of 12 lines per step still limits how much you see in the pane.